A new analyst at an insurance company signs in to Claude and sees only her settings page. She can't open any product and files a help desk ticket. The company is on a Claude Enterprise plan, and her organization role is Custom.

The Custom role carries no default capabilities or permissions. A Custom member's access comes entirely from the custom roles assigned to the groups they belong to. If the member is in no group, or none of their groups has a custom role assigned, they have no permissions, can't access any products, and land on the settings page at sign-in.

The fix is in Organization settings > Groups: open a group's edit form and add her to a group that has a custom role, or assign a custom role to a group she is already in. For groups synced through SCIM, membership is changed in the identity provider.